**Q: No auth on my MCP server. How should I generate the state IDs?**

Treat them as unguessable capability tokens. SEP-2567 (created 2026-03-11), which replaces Model Context Protocol sessions with explicit state handles, says that on a server without authentication the handle is necessarily a bearer token, because possession is the only thing the server can check. The handle should be generated from a cryptographically secure random source with at least 128 bits of entropy, for example a UUIDv4 or 22+ characters of URL-safe base64. It should never be derived from predictable inputs, and it should have a bounded lifetime. The tradeoff matches that of "anyone with the link" share URLs and password-reset tokens: anyone who obtains the token has access for its lifetime.